**Q: Go and Java syntax for the Claude refusal fallback state?**

A: Each SDK has its own way to build the state object for the client-side refusal fallback middleware (beta), which retries refused Claude requests on other models. In Go, take a pointer to an empty struct and pass it with a helper from the `betafallback` package:

```go
state := &betafallback.BetaFallbackState{}
opt := betafallback.WithBetaFallbackState(state)
```

Java uses a `create()` method and sets the state on the request options builder:

```java
BetaFallbackState state = BetaFallbackState.create();
RequestOptions.builder().fallbackState(state);
```

The middleware itself is `betafallback.BetaRefusalFallbackMiddleware()` in Go and `BetaRefusalFallbackInterceptor` in Java. In both languages it handles only Create a Message calls made through the beta namespace.